**Q: Our service config needs a single baseline for how hard Claude Fable 5 works on a request. What's the setting called, and what value goes in?**

The setting is effort, and the value to use is `high`, the recommended default for most tasks on Claude Fable 5. Effort is the primary control for the trade-off among three things: how intelligent the response is, how long you wait for it (latency), and what it costs. When you need to shift that balance, adjust effort first. Since `high` is the recommendation for most tasks and not for all of them, leave room for per-workload overrides: `xhigh` exists for the most capability-sensitive work, and `medium` or `low` for routine jobs.